**Q: New here. Do I have to write my own file-reading and search tools for a Claude Agent SDK agent, or does something exist already?**

You don't need to write them. The Claude Agent SDK comes with built-in tools, among them Read, Edit, Bash and Grep. In Python you add one by putting its name in the `allowed_tools` list of `ClaudeAgentOptions`. Custom tools, which you bundle into an in-process MCP server with `create_sdk_mcp_server`, go in that same list under the pattern `mcp__{server_name}__{tool_name}`:

```python
allowed_tools=["Read", "Grep", "mcp__expense__check_policy"]
```

This line combines two built-ins with a custom `check_policy` tool from a server named `expense`. Whether a tool runs without approval depends on `permission_mode`: tools that write files or run shell commands prompt unless you set `"acceptEdits"` or `"bypassPermissions"`.